**Q: I've reviewed plenty of reports that say "drift was checked" and stop there. What numbers does Claude for Manufacturing's root-cause-capa skill insist on showing for its control chart?**

Five rows are required in the figures block for the SPC (statistical process control) check: the centreline, the UCL (upper control limit), the LCL (lower control limit), the basis, and the run rule with its result. The basis states individuals or X-bar, n points, and which runs were used. These rows are printed every time, including when nothing drifted, because the numbers are the evidence that the check ran. The skill's example of such a line is "UCL 0.00207, no point beyond, no run rule fired". In its view, a response that says "drift was checked" and shows no limit has not shown its work.